`forMessages()` is one of two static constructors on `MessageAccumulator`, the Anthropic PHP SDK class that builds a complete message from a streamed Claude API response. It matches streams opened on `$client->messages`. Its counterpart, `forBetaMessages()`, matches streams opened on `$client->beta->messages`. The choice follows the endpoint that produced the stream.

```php
use Anthropic\Lib\Streaming\MessageAccumulator;

$accumulator = MessageAccumulator::forMessages();          // $client->messages
$betaAccumulator = MessageAccumulator::forBetaMessages();  // $client->beta->messages
```